**My TypeScript Agent SDK app counts on `allowedPrompts` in `ExitPlanMode` to ask for Bash permissions for carrying out the plan. That still works, right? Nothing errors.**

It no longer has any effect. `allowedPrompts` on `ExitPlanMode`, the tool that leaves plan mode, is deprecated and ignored. You see no error because Claude Code keeps accepting the field so that existing callers and transcripts continue to validate:

```typescript
type ExitPlanModeInput = {
  /** Deprecated: no longer used. */
  allowedPrompts?: Array<{
    tool: "Bash";
    prompt: string;
  }>;
  [k: string]: unknown;
};
```

Your expectation matches older behavior. Before Claude Code v2.1.205, the field requested prompt-based Bash permissions for implementing the plan. On v2.1.205 or later, don't rely on these entries to request any permission.